**Q: Every work item is being refused in our openshell-policy setup. Could it be related to how our organization issues secrets?**

It could. In Anthropic's openshell-policy quickstart, which runs Claude Managed Agents session tools in NVIDIA OpenShell sandboxes, the host decodes the work secret in order to pick out the session token. An organization that issues no per-session secret gets every work item refused. The architecture document lists the work secret's format as an open point for a second reason too: the format is not documented, so the host's decoding step depends on a layout that has no published description. Check whether your organization issues a per-session secret.